The `usage.output_tokens_details.thinking_tokens` field, returned in Messages API responses, counts the thinking tokens among a response's billed output tokens. Anthropic's changelog gives two uses for it. Developers can see what thinking costs on their real traffic, and they can tune their budget from that figure.

```
usage.output_tokens_details.thinking_tokens
```